Bucket ownership decides what a platform does next when it tries to read a message and gets a 404 error. This applies to platforms offering Enterprise Frontier Safeguards (EFS) to their customers on Claude Platform. For a customer-held bucket, the customer is the one who reviews it. For a bucket in the platform's own hands, the platform opens that bucket and searches it for the message's Transcript.